Back from a long holiday, Marguerite returns to a GitHub pull request that her team left untouched. Claude had been minding it when she left, but it has since signed off.

PR Steward, the Claude Code feature that watches pull requests, stops when a pull request goes idle. Its comment begins `Claude PR Steward stopped watching this pull request because for <N> days no person has commented or reviewed here`, with the actual number of days in place of `<N>`. The condition is that no person has commented or reviewed, and nobody but PR Steward has pushed, for that many days. PR Steward's own pushes don't count as activity.

To bring it back, Marguerite adds the `claude-pr-steward-watching` label or comments `@claude steward`.